**I'm about to ship a web app with Zoom video and want it to look good. Is there a short checklist I can review first?**

The HD video resolution guide in the Zoom plugin for Claude names five best practices for HD in Zoom's web SDKs. First, size the video container correctly, since video scales down in a container that is too small. Second, handle window resize. Third, check support for SharedArrayBuffer, a browser feature that sending 720p video requires. Fourth, limit the number of concurrent HD streams. Fifth, maintain a 16:9 aspect ratio. Three of the five concern layout (size, resize and ratio), while the other two concern browser capability and stream counts.